**Getting longer model output in a Claude Code mod**

If model output requested by a Claude Code mod needs more than 1024 tokens, the default setting is too small. The allowance can go higher, with a ceiling of 64,000 or the output limit of the model in use. A mod is a plugin whose hooks call the mods API, and the value to change is `maxTokens` on the `$.model.complete` call.